Budget analysts at a school district are new to Claude for Microsoft 365, the add-in for Excel, Word, and PowerPoint, and their manager does not want them switching to a mode where Claude changes spreadsheets without asking. In Claude for Government, the control sits on the **Microsoft 365 features** card under **Sessions and access** on the **Config** page.

The card's **Accept all edits** setting, on by default, lets members switch to **Accept all edits**, where Claude makes most edits to the open file without asking. The administrator turns it off, which also turns off **Skip all permissions**. The same card holds **Attach files to chat**, also on by default, which lets members attach files to chat by picking, dragging, or pasting them. The analysts attach last year's workbooks often, so that one stays on.